**The Security scan column**

Security scan is a column of the plugin Inventory table in Claude Organization settings on Team and Enterprise plans. It shows the result of each item's security scan. The column is present only when the Skill and plugin security scanning switch, on the Policy tab of Plugins & skills, is on. With that switch off, a Version column appears in its place.